Members of an organization's Team or Enterprise plan are told about data access and control at the start of their account's life. That subject covers matters such as who manages the account's data and who can request access to it, which is the organization's designated Primary Owner. The information reaches the member when their Claude for Work plan account is set up.